**Fallback for declared MCP App icons**

A declared icon is the custom image an MCP server offers for Claude to show on an MCP App. When none of the declared icons meets the requirements, Claude falls back to the listing's logo or the connector's icon. The fallback is silent, with no error shown. An icon that does meet every requirement can still be absent, because the organization may not have access to declared icons or the conversation may not offer them.